**`List` or `ListAutoPaging`: which one am I supposed to use?**

*Autocomplete in the Anthropic Go SDK offers both on `client.Messages.Batches`, and I can't tell them apart.*

They differ in who handles the pages. Paginated list endpoints in the Claude API return their results a page at a time, and the Go SDK gives you two styles for reading them.

A `.ListAutoPaging()` method returns an iterator that walks through the items of every page and requests further pages whenever it needs them. Pick it when you care about the items and not about page boundaries.

A `.List()` method makes one fetch and hands back a standard response object for that single page. That object has helper methods, such as `.GetNextPage()`, so your code decides whether and when to continue.